**Do I need the beta flag on turn two of a Claude message thread, or does the create call switch it on for the whole conversation?**

You need it on turn two and on every turn after that. Message threads on the Claude API are in beta, and when you build requests yourself, the create request and each continue request must all carry the `message-threads-2026-08-12` beta header. In the Anthropic Python SDK, pass it to each `client.beta.messages.create(...)` call:

```python
betas=["message-threads-2026-08-12"]
```

Keep the whole list stable, too. The set of betas in the `anthropic-beta` header is a fixed field of the thread, so adding another beta partway through returns a 400 error with the code `thread_fingerprint_mismatch`. The SDK thread helper, if you use it, adds the message threads header for you.